Marco joined a logistics company last week and inherited a Java codebase. He needs to learn who calls a method named `process` before he changes it, but a text search returns hundreds of unrelated matches.

In Claude Code, Claude can call the LSP tool directly, which draws on a running language server. With it, Claude can:

- jump to the definition of a symbol
- find every reference to a symbol
- get type information at a position
- list the symbols in a file
- search the workspace for a symbol by name
- find the implementations of an interface
- trace call hierarchies

Marco asks Claude to trace the call hierarchy of the method. This works once he has installed a code intelligence plugin for his language and the language server binary. The tool stays inactive in cloud sessions.